**Q: My site is all front end. I figure I can ship the Zoom web Meeting SDK to production with no server and sign the join request in the browser. Fine?**

No. The `build-zoom-meeting-sdk-app` skill in the Zoom plugin for Claude (anthropics/knowledge-work-plugins) says a backend is required for production. Its warning reads "Never expose SDK Secret in client code." The signature needed to join a meeting is a JWT signed with that secret, so it is generated server-side.

The skill's Node.js example is a `POST /api/signature` endpoint. It reads `meetingNumber` and `role` from the request body, signs the token, and returns the signature along with `sdkKey`:

```javascript
app.post('/api/signature', (req, res) => {
  const { meetingNumber, role } = req.body;
  // ... build and sign the JWT as `signature` ...
  res.json({ signature, sdkKey: process.env.ZOOM_SDK_KEY });
});
```